A developer reviewing logs for a pet supply reorder bot sees three API requests for one customer question, with fresh reasoning after every lookup. He wonders whether the bot accidentally started three exchanges.

On the Claude API, the requests in a tool loop that answer one user question make up a single assistant turn. Claude thinking again after each tool result inside that turn is called interleaved thinking.

An illustration with claude-opus-5-6 and `thinking={"type": "adaptive", "display": "summarized"}` runs as follows. In the first request, Claude thinks that it needs stock and sales, then calls `get_record` for MUG-7. In the second, it works out that 140 units at 45 a week lasts about 3 weeks, and fetches supplier SUP-2. In the third, it sees a 4-week lead time, notes a gap of about 1 week, and answers. Between requests, the application appends `response.content` unchanged, followed by the tool results.